**My validation code rejects anything negative, and now half the numbers in my 8-bit Voyage AI embeddings fail. Bug?**

Most likely not. You probably requested `output_dtype="int8"`, the signed variant of Voyage AI's 8-bit quantization, where negative values are legitimate. Both 8-bit formats return each embedding as a list of 1-byte integers, but the ranges differ:

| `output_dtype` | Sign | Range |
| --- | --- | --- |
| `int8` | signed | -128 to 127 |
| `uint8` | unsigned | 0 to 255 |

You can widen the check to accept -128 through 127, or request `output_dtype="uint8"` if your pipeline expects non-negative bytes. Either format takes a quarter of the space of the default 32-bit `float` output. Before switching, check that your Voyage AI model supports the data type, since availability varies by model.